Archive a Dream (`POST /v1/dreams/{dream_id}/archive`) in the Claude API rejects dreams that are still in progress. If the dream, an asynchronous job that reorganizes a memory store, has the status `pending` or `running`, the call returns a 400 error. Such a dream has to be canceled first, and `canceled` is one of the three statuses the endpoint accepts, alongside `completed` and `failed`. The Dreams API that includes this endpoint is in research preview.